A role called `anthropic-efs-admin` might seem a tidy label for managing Enterprise Frontier Safeguards (EFS) storage, but the S3 bucket policy would refuse it. The policy denies IAM roles named `anthropic-efs-*`, sparing only path-less roles in the bucket's AWS account that start with `anthropic-efs-<RoleDigest value>-`, where the digest is the stack's 20-character role-name value. Any role of yours that touches the bucket, the deploying role included, needs a name and a path free of the string `anthropic-efs-`.